To find out whether a Global Admin's consent for the Claude Office add-in went through, check whether the add-in's service principal exists in the tenant. An error saying "does not exist" means the consent was not completed. Getting back the GUID that was passed in means the service principal is there and the approval succeeded. The check given in `/claude-for-msft-365-install:consent` is this `az ad sp show` call:

```bash
az ad sp show --id c2995f31-11e7-4882-b7a7-ef9def0a0266 --query appId -o tsv
```